**Scope of anthropics/claude-ai-mcp**

The anthropics/claude-ai-mcp repository, GitHub home for communication about Model Context Protocol (MCP) integration in Claude.ai, covers five areas:

- **Integrations**: connecting MCP servers to Claude.ai
- **Session Management**: initialization, reconnection and lifecycle behavior
- **Protocol Support**: SSE, Streamable HTTP and transport changes
- **Tool & Resource Handling**: how Claude.ai discovers and invokes MCP tools
- **OAuth & Authentication**: token handling for MCP servers